`ThinkingConfigAdaptive.Display.SUMMARIZED` is the Claude Java SDK value that opts in to summarized thinking text in responses. It matters on Fable 5/5.1/5.2, Mythos 5/5.1/5.2, Opus 4.7+ and Sonnet 5+, where the display setting defaults to omitted and the thinking text arrives empty. Pass it to `.display(...)` on the adaptive thinking builder:

```java
.thinking(ThinkingConfigAdaptive.builder()
    .display(ThinkingConfigAdaptive.Display.SUMMARIZED)
    .build())
```